Seven separate playbook positions are needed on AI/ML training rights, because the review skill that checks contracts applies a seven-point sub-checklist to that clause. One overall stance, whether hard no, case-by-case or don't care, falls short of what the checklist requires. This rule is set out in the cold-start-interview skill, which onboards contracts teams to the commercial-legal plugin in Anthropic's claude-for-legal repository and has Claude ask about the dimensions one by one.